**If I set the clearing trigger to 30,000 tokens, my context never goes above 30,000, right?**

The trigger is not a cap. In the Claude API's beta `clear_tool_uses_20250919` edit (enabled by `context-management-2025-06-27`), `trigger` marks the point past which clearing can fire, and the most recent `keep` tool results always stay. If those results are large, the context remains large.

The Claude Cookbook's context engineering example (published March 20, 2026) showed this. A research agent reading eight files peaked at 335,279 tokens without clearing. With a trigger of 30,000 and `keep` of 4, it peaked at 173,137 tokens. That was a big reduction, yet still well above 30,000, because the most recent large file reads were kept in context.